**Incident review: Claude API calls stopped after a Google service account was recreated**

*What happened.* During a cleanup, an engineer deleted `inference-worker@my-project.iam.gserviceaccount.com` and created an account with the identical address. The Compute Engine worker using it could still fetch Google identity tokens, but its Workload Identity Federation (WIF) exchange for a Claude API access token began returning `401` `authentication_error` with the message `Authentication failed`.

*How the cause was found.* That response is opaque, so the on-call engineer opened the Claude Console's authentication history page, `platform.claude.com/keys/workload-identity?tab=history`, where the deny reason appears. She then reread the federation rule, which decides which tokens may act as an Anthropic service account:

```json
{
  "name": "gcp-inference-worker",
  "issuer_id": "fdis_...",
  "match": {
    "audience": "https://api.anthropic.com",
    "claims": {
      "sub": "104892101234567890123",
      "email": "inference-worker@my-project.iam.gserviceaccount.com"
    }
  },
  "target": {
    "type": "service_account",
    "service_account_id": "svac_..."
  },
  "workspace_id": "wrkspc_...",
  "oauth_scope": "workspace:developer",
  "token_lifetime_seconds": 600
}
```

*Why it failed.* The rule matches both `email` and `sub`, as Google Cloud rules should. The `sub` value is the account's numeric unique ID, and Google never reuses one. The replacement account kept the old address but carried a different ID, so the rule did its protective job and refused an identity that merely shared the email.

*Resolution.* Having confirmed that the new account was legitimate, the team looked up its ID and used it as `claims.sub` in the worker's rule:

```bash
gcloud iam service-accounts describe inference-worker@my-project.iam.gserviceaccount.com --format='value(uniqueId)'
```

A proposal to loosen the match with `subject_prefix` was rejected. Google IDs have no stable prefix, and a trailing `*` would match arbitrary service accounts in every Google Cloud project.